The `create` method under `client.beta.agents` in Anthropic's Ruby SDK takes `name:`, `model:`, `system_:` and `tools:` and returns a Claude Managed Agents agent. That agent is a reusable, versioned object with an `id` and a `version`. The example passes the model as a Symbol. The system prompt keyword ends in an underscore because the SDK avoids shadowing `Kernel#system`.

```ruby
agent = client.beta.agents.create(
  name: "Coding Assistant",
  model: :"claude-opus-5-6",
  system_: "You are a helpful coding assistant.",
  tools: [
    {
      type: "agent_toolset_20260401",
      default_config: {permission_policy: {type: "auto"}},
      configs: [
        {name: "web_fetch", enabled: false},
        {name: "web_search", enabled: false}
      ]
    }
  ]
)
```